# The Life of a Stroke in the Zoom Whiteboard Sample

A collaborative whiteboard is one of the samples in the In-Meeting Apps guide of the Zoom plugin, found in Anthropic's knowledge-work-plugins repository. The guide concerns Zoom Apps, such as collaboration tools, that run in the Zoom client during meetings. The whiteboard syncs an HTML canvas in real time, and a single stroke passes through these stages.

1. **Mouse down.** The app sets `isDrawing` to true and records the pointer position in `lastX` and `lastY`.
2. **Mouse move.** While drawing, each movement `e` becomes a stroke object.
3. **Local draw and broadcast.** The stroke is painted on the local canvas and sent to the others.

```javascript
const stroke = {
  from: { x: lastX, y: lastY },
  to: { x: e.offsetX, y: e.offsetY },
  color: currentColor,
  width: currentWidth
};

drawStroke(stroke);
broadcastStroke(stroke);  // Sync with others
```

4. **Remote draw.** Strokes received from other participants go to the same `drawStroke` function, which draws a line on the canvas between the two points in the given color and width.

```javascript
onRemoteStroke((stroke) => {
  drawStroke(stroke);
});
```

The sample calls `broadcastStroke` and `onRemoteStroke` without defining them. Separately, the guide's table of app types describes Collaborate as the shared-state app and lists `startCollaborate`, `connect` and `postMessage` as its key APIs. The same table has a type with nothing on screen, the background app, which runs without visible UI on events and REST API calls.